Claude can take over call prep for individual sales reps, and Anthropic says a rep who hands it that work can save time every day. Anthropic adds that the benefits compound when the whole sales team adopts Claude. The company makes both points in "Building an AI-native revenue organization," its September 15, 2026 article on rolling out Claude across a sales organization.